**Four kinds of text on a tear sheet, compared**

Word documents made by the tear-sheet skill of the S&P Global plugin, kept in the anthropics/financial-services repository, get their text styles from component functions built on the `docx` library. Sizes in that library are half-points.

| Element | Function | Size | Style |
|---|---|---|---|
| Company banner | `createHeaderBanner` | 36 (18pt) | Bold white, left-aligned, on 1F3864 |
| Section title | `createSectionHeader` | 22 (11pt) | Bold, colored 1F3864 |
| Bullet item | `createBulletList` | 18 | Starts with a "•" run |
| Footer line | `createFooter` | 14 (7pt) | Italic, centered, 666666 |

The navy PRIMARY color, 1F3864, plays two roles. In the banner it is a background applied with `ShadingType.CLEAR`, and in section titles it is the text color.

Spacing also differs. The banner has 0 after it. A section title has 240 (12pt) before and 0 after, and its underline is a bottom border on the same paragraph (`BorderStyle.SINGLE`, size 1, CCCCCC). Bullet paragraphs have 60 after, and their indent depends on the `style` argument: "synthesis", the default, indents 360 DXA from the left with a 180 hanging indent, while "informational" indents 180 DXA with no hanging indent.

Return values vary too. `createHeaderBanner` gives an array of two elements, the banner paragraph and a key-value table. `createSectionHeader(text)` gives a single paragraph, and `createBulletList(items, style)` gives one paragraph per item. `createFooter(date)` gives a docx `Footer` containing two lines: "Data: S&P Capital IQ via Kensho | Analysis: AI-generated | [date]" and "For informational purposes only. Not investment advice."